**Counting each parent customer once**

To get correct customer rankings, sums and concentration figures from QuickBooks, each parent customer has to be counted a single time. The sales-by-customer summary repeats such customers, so the rows flagged as totals by their metadata type are removed first and the parent's summary row is kept. Skipping the filter is said to produce wrong concentration on every occasion, not just some. Claude receives this instruction from the report-builder skill, which is part of Anthropic's small-business plugin.